Registered agent report upload is sub-mode 3b of the entity-compliance skill (corporate-legal plugin, `anthropics/claude-for-legal`):

```
/corporate-legal:entity-compliance --update --from-report
```

The user uploads a compliance report from CT Corp, National Registered Agents or a similar service, as a PDF, CSV or Excel file. For each entity, the skill has Claude extract the filing type and due date, the last filed date if present, good standing status with the date confirmed, and any flags or warnings from the agent, then update the matching entities.